Someone on an e-commerce tooling team wrote a helper that appends missing braces and quotes to broken tool arguments, so that a chart of Claude's tool usage in cloud sessions would stop failing.

Those arguments are cut off on purpose, and the Compliance API says which ones. On the remote session messages endpoint (Claude Enterprise organizations only), `tool_use_input_max_bytes` and `tool_result_max_bytes` limit the bytes returned for each tool block, 10,000 by default. Any block shortened by either cap carries `"truncated": true`. A shortened `tool_use` input is not valid JSON, and patching its punctuation does not restore the missing content.

The helper can go. The job should check `truncated` first and parse inputs only from blocks that are whole. For the remainder, it can raise the cap and fetch the transcript again; `tool_use_input_max_bytes=-1` requests the server maximum, about 1 MiB for each string.